Format and tone are two of the things a user states when describing a Claude Skill for Claude to create. Naming the format gives Claude the exact shape to fill in, as in "Three sections, wins, blockers, and priorities, each with at most three bullets". Setting the tone means saying who will read the output and how it should read, for instance "direct and factual, written for a manager to skim".